**Network map in words: where an MCP tunnel on Kubernetes connects**

A cluster running Anthropic's Helm chart for MCP tunnels on Claude Platform (research preview) needs connectivity to Anthropic and to its own MCP servers.

| Destination | Port and protocol | Requirement |
| --- | --- | --- |
| `api.anthropic.com` | 443 TCP | Outbound from the cluster |
| Tunnel edge | 7844 TCP and UDP | Outbound from the cluster |
| Upstream MCP servers | The port in each route URL | Reachable from the cluster |

An upstream server is an MCP server that the tunnel exposes to Claude. Each one gets a name-to-URL entry under `gateway.config.routes`. The entry `search: http://search-mcp.internal:8080` makes that server available to Claude at `search.<your-tunnel-domain>`. Routes to in-cluster Services may also need `gateway.config.upstream.allowed_ips` for upstream IP validation, since some managed Kubernetes distributions place the Service CIDR outside the standard private ranges.

The `hello-mcp` sample server, meant for operators with nothing else to test against, shows one port repeated across layers. Its Python file `hello_server.py` builds an `MCPServer` from `mcp.server`, defines one `@mcp.tool()` function named `hello` that returns `f"Hello, {name}!"`, and listens this way:

```python
mcp.run(transport="streamable-http", host="0.0.0.0", port=9000, stateless_http=True)
```

The file lives in ConfigMap `hello-mcp-src` and is mounted at `/app` in a `python:3.13-slim` container, which runs `pip install --quiet mcp` at startup. The Service forwards port 9000 to target port 9000, and the matching route is `echo: http://hello-mcp:9000`.

To deploy the sample, create its namespace with `kubectl create namespace mcp-tunnel --dry-run=client -o yaml | kubectl apply -f -`. Then apply the ConfigMap, the single-replica Deployment and the Service with `kubectl -n mcp-tunnel apply -f -`.